A wind-farm operator's turbine-alarm explainer lives on a closed network. Its engineer plans to hand Anthropic SPIRE's signing keys directly, but has two doubts: where the keys come from, and whether the firewall must open for the address entered during registration.

This is `inline` mode for a Workload Identity Federation issuer. From a machine that can reach the SPIRE OIDC Discovery Provider, fetch its JSON Web Key Set (JWKS):

```bash
curl https://oidc-discovery.prod.example.com/keys
```

The contents of the returned `keys` array go into `"jwks": {"type": "inline", "keys": [...]}`.

The firewall can stay shut. In `inline` mode Anthropic never tries to reach `issuer_url` and only compares it with the `iss` claim of the JWT-SVID, the workload's signed identity token. The inline keys do need an update at each SPIRE rotation, with superseded keys removed once their tokens expire.